**Comparison: standalone skills and MCP-enhancing skills in Anthropic's guide**

Skills are workflows taught to Claude once and then applied consistently. Anthropic's "A complete guide to building skills for Claude" (January 29, 2026) treats two kinds.

| | Standalone skill | Skill that enhances an MCP integration |
|---|---|---|
| Works with | Claude's built-in capabilities | An MCP integration |
| Patterns in the guide | Patterns for standalone skills | Patterns for MCP-enhanced workflows |
| Extra material | General guidance applies | General guidance applies, plus a dedicated section on MCP + Skills |

Much of the content is relevant to both columns. The guide teaches technical requirements and best practices for skill structure, patterns that have worked across different use cases, common troubleshooting patterns, and how to test, iterate on and distribute skills.

Of the four audiences that the guide names, one is defined by MCP: connector builders adding workflow knowledge to their integrations. The other three are defined by their goals. They are developers who want Claude to follow specific workflows consistently, power users automating repeatable tasks, and teams looking to standardize how Claude works across their organization.

These audiences mirror the demand that Anthropic said it had observed. In announcing the guide, the company stated that since launching Skills in October it had seen strong interest from the same four groups. It noted that MCP connector builders were pairing their integrations with reliable workflows, that power users were automating tasks like document creation or research processes, that developers were after consistent adherence to specific workflows, and that teams wanted Claude to operate in a standard way across their organization.